**Drill: does this turn trigger compaction?**

Keep-tail compaction, in beta on the Claude API, summarizes older turns and resends the last few unchanged. Anthropic's Python SDK example asks eight questions in sequence and runs this test after each reply:

```python
COMPACT_AT_TOKENS = 2000
KEEP_TURNS = 2

conversation_tokens = response.usage.input_tokens + response.usage.output_tokens
if conversation_tokens > COMPACT_AT_TOKENS and KEEP_TURNS < turn < len(QUESTIONS):
    split = -2 * KEEP_TURNS
    older, recent = history[:split], history[split:]
```

Here `turn` counts from 1 and `len(QUESTIONS)` is 8. The token counts below are made up for practice.

| Turn | Input tokens | Output tokens | Compacts? |
| --- | --- | --- | --- |
| 2 | 1,900 | 400 | No |
| 4 | 1,700 | 300 | No |
| 5 | 1,800 | 300 | Yes |
| 8 | 2,600 | 350 | No |

Turn 2 exceeds the threshold, but two turns are no more than the program keeps, so `older` would be empty. Turn 4 totals exactly 2,000, and the comparison demands a larger number. Turn 5 passes all three checks. Its input alone is under the threshold, yet the output counts as well, since the next request sends that reply back. Turn 8 is the last question, which `turn < len(QUESTIONS)` excludes.

If turn 5 is the first compaction, the history holds ten messages. One turn is a `user` message plus its reply, so `split` is -4: six messages go to be summarized, and four are kept, starting with a `user` message.

The 2000 figure is low on purpose, so that a brief demonstration reaches compaction. In a real application, set the threshold close to the actual input budget.